**Q: Odd result: Smart Reports are off for us, but the attribution flag is true. Bug?**

That combination is valid. In the Claude Compliance API's `GET /v1/compliance/organizations/{organization_id}/settings`, `smart_reports_enabled` says whether Smart Reports, which show how the organization uses Claude, are on. `smart_reports_attribution_enabled` ("Allow attribution to individual org members") says whether those reports can show which member ran a session. Because attribution also applies to earlier reports, it can be true while Smart Reports are off.

Two more cautions apply. A false attribution value does not guarantee anonymity, since a name can still appear in a report. And the attribution entry can be omitted when the API key was not created in the requested organization, so its absence does not mean it is off.